A developer who needs to know accurately how many tokens a prompt, string or file takes up for a Claude model can ask the Claude API directly. The text goes into a message, the message is sent along with a model ID, and the count comes back in the response. This job belongs to the token counting endpoint, `count_tokens`, whose HTTP route is `POST /v1/messages/count_tokens`.